**New here. If Claude's code execution tool only offers Bash and file editing, how does it run Python? Do I have to set up an interpreter?**

There is nothing to set up, because Python comes pre-installed in the sandboxed container used by the Claude API code execution tool. Claude combines the tool's two capabilities to use it. First it writes the Python code with the file operations sub-tool, the part that creates, views, and edits files. Then it runs that code with a Bash command.

Both steps can happen in one Messages API request, for example to `claude-opus-5-6` with this entry in `tools`:

```python
tools=[{"type": "code_execution_20250825", "name": "code_execution"}]
```